A retired engineer spends his mornings reading about companies whose shares he might buy, and he has started looking at options too. He already works with Claude and wonders whether the Claude marketplace has anything built for studying stocks and options.

It does: Clear Street, a plugin listed at claude.com/marketplace/plugins/clearstreet. The listing sums up its purpose in one line, "Research and Analyze Stocks and Options." That matches both halves of his interest, since the plugin is meant for shares and for options alike. To set it up, he opens the Clear Street page in the Claude marketplace and selects "Add to Claude," which opens in a new tab. The same page lists the plugin's tools, among them `search_instruments`, `get_option_contracts` and `get_news`.